An engineering lead, who is not a lawyer, runs a legal review of his team's new feature and expects a green light at the end. Instead he is asked whether he has reviewed the launch with an attorney.

That question comes from a gate in the launch-review skill of the product-legal plugin, in Anthropic's claude-for-legal repository. Before issuing a "Clear to ship" or "Ship with conditions" call, the skill tells Claude to read `## Who's using this` in the plugin's CLAUDE.md config. If the role there is Non-lawyer, Claude is to ask whether the user has reviewed the launch with an attorney and not to proceed to either call without an explicit yes.

Two other calls skip the gate. "Blocked pending X" and "Needs escalation" can be given to him without that confirmation, because the skill treats them as review calls, not clearances.